**Responding to `notifications/events/list_changed`**

`notifications/events/list_changed` tells a Model Context Protocol (MCP) client that the server's event types, or their descriptors, have changed. SEP-3415, the Final proposal for the Events extension created on 2026-10-05, says the client SHOULD respond by calling `events/list` again. That method returns the event types a server offers, so repeating it refreshes the client's registry of event types. The handling is consistent with two core MCP notifications, `notifications/tools/list_changed` and `notifications/resources/list_changed`.